A vice president at a buyout fund closed an acquisition last week, and the partners want a board-ready roadmap showing how the company will earn more under new ownership. The value-creation-plan skill, part of the private-equity vertical plugin in Anthropic's GitHub repository anthropics/financial-services, is written for this job. It has Claude structure a post-acquisition value creation plan in which revenue, cost and operational levers are mapped to an EBITDA bridge, the walk from current to target earnings before interest, taxes, depreciation and amortization. The plan also includes 100-day priorities, KPI (key performance indicator) targets and accountability frameworks. The skill names three uses: planning post-close execution, preparing operating partner materials, and building a board-ready value creation roadmap. The repository's README says outputs are drafts of analyst work product for review by a qualified professional.